To authenticate with Vertex using an arbitrary credential file, set the environment variable `GOOGLE_APPLICATION_CREDENTIALS`. This is the alternative to Google Cloud Application Default Credentials, the login method behind `gcloud auth application-default login`. Both approaches are mentioned for the Anthropic Computer Use Demo in the anthropics/claude-quickstarts repository, where the worked Vertex example relies on Application Default Credentials.